**Q: I thought permissions on a whole connector could only say `use` or `always_allow`, but I just saw `managed` on one. Is that valid?**

It is valid. In the Claude API's List RBAC Role Permissions results (beta, Claude Enterprise organizations only), grants on a `connector` or `all_connectors` resource accept more than tool access. Their `action` can be a tool-access action (`use` or `always_allow`), the scope action (`grant`), or an authentication-method action (`interactive` or `managed`). The `managed` you saw belongs to that last group. If your code validates `action` against an allowed list for these two resource kinds, include all five values: `use`, `always_allow`, `grant`, `interactive` and `managed`.